**Linking a Managed Agents vault to one of your own users in Java**

An application that keeps a user's MCP server credentials in a Claude Managed Agents vault can record which user the vault belongs to. The user's ID, for example `usr_abc123`, is stored as vault metadata under a key such as `external_user_id`. With the Anthropic Java SDK's beta vaults API, wrap the value using `JsonValue.from` (the class is `com.anthropic.core.JsonValue`) and put it into `VaultCreateParams.Metadata`.

```java
var metadata = VaultCreateParams.Metadata.builder()
    .putAdditionalProperty("external_user_id", JsonValue.from("usr_abc123"))
    .build();

var params = VaultCreateParams.builder()
    .displayName("Alice")
    .metadata(metadata)
    .build();
```